**Q: Hi! I'm building a trace view and want to display the URL for each Anthropic SDK call. Is there one attribute for that, and is it always there?**

Use `url.full`, a string attribute on Anthropic SDK OpenTelemetry spans for requests. It is made of `url.scheme`, `server.address` (the host of the client's base URL), the port when the base URL has one, `url.path`, and `url.query` (the query string, limited to parameters that the endpoint defines).

It isn't always present. In metadata-only mode, `url.full` is absent whenever that mode leaves out `url.query`, which happens when the query has a sensitive parameter such as `email`. Your trace view should handle spans where the attribute is missing.